The Frontend Design plugin, according to its Claude marketplace listing, enables Claude to generate distinctive, production-grade frontend interfaces that stand out from generic AI-generated designs. The listing says the resulting code is polished and names four qualities it carries: bold aesthetic choices, distinctive typography and color palettes, high-impact animations, and context-aware visual details.